**The session viewer in my browser is at `127.0.0.1`. How does it get data from the Claude API?**

*I ran `ant beta:sessions connect <session-id> --web` and assumed the page would call the API directly with a token passed along from my shell.*

It works through the CLI instead. With `--web`, the `ant` process starts a local server on `127.0.0.1` and serves the Console's viewer for your Managed Agents session from it. The page's only conversation partner is that local process. `ant` makes the API calls itself, so your credentials never leave the CLI and the page does not receive them.

That server stays up until you press Ctrl+C in the shell where the command is running.